An online shop is replacing its checkout, and Mei, the engineer who wrote the new version, wants to merge it without showing it to every customer at once. Her team already has a consistent way of writing its on-off switches, and she doesn't want a new style creeping in.

The CodeControl skills of the LaunchDarkly plugin for Claude cover this. With them, Claude creates feature flags that follow the codebase's existing patterns and wraps new code in those flags. Claude also manages targeting, rules, and progressive rollouts in each environment, so Mei can decide who gets the new code and widen the audience in steps. After installing the plugin and signing in to LaunchDarkly, she can use two requests from the plugin's listing: "Create a flag for the new checkout flow and wrap the code in it," and later "Roll out new-checkout to 10% of users in production."